A volunteer who codes for a food bank wants a Zoom bot to post a one-line shift reminder, and he wonders how the message itself has to be shaped.

The chatbot example in the Zoom plugin, a partner-built Claude plugin in the anthropics/knowledge-work-plugins repository, puts the message in a `content` object. That object has an optional `head` whose `text` is the title, and a `body` array of elements that each carry a `type`. Plain text is a single element of type `message`, with no `head`:

```javascript
async function sendTextMessage(toJid, accountId, text) {
  return sendChatbotMessage(toJid, accountId, {
    body: [
      { type: 'message', text: sanitizeMessage(text) }
    ]
  });
}
```

Here `sendChatbotMessage` posts the content to Zoom, and `sanitizeMessage` cleans the text and limits it to 4096 characters. The example's button and field messages add a title with `head: { text: title }` beside `body`.